# Which sessions get gateway policy unaided, and which need an opt-in

On machines that carry client-side managed settings, a Claude Code session signed in with `/login` retrieves its own policy from the Claude apps gateway and requires no opt-in. Claude Desktop's Cowork sessions are different, as are its Code tab sessions covered by a `cli` policy: an administrator has to opt those in, and for a Code tab running over SSH the change goes on the remote host. The setting to deploy is `parentSettingsBehavior: "merge"`.